Message threads became supported in the Anthropic Python SDK (anthropic-sdk-python) with version 2.2.0, released on 2026-10-23. The feature arrived two days after version 2.0.0, so it belongs to the 2.x line. Later releases built on it: version 2.25.0, dated 2026-12-22, added the ability for threads to resume a turn from its token.